**Code review: artifact handling in an eval runner**

A teammate is hill-climbing a Claude API app that reads a PDF and writes an HTML page, meaning they rerun a fixed eval after each change. Their round 2 runner put both artifacts on the case's `results.jsonl` row, shown here trimmed:

```json
{"prompt_id": "case_3", "rep": 0,
 "attachments": [
   {"kind":"pdf","ref":"/home/dev/flow/baseline/inputs/case_3.pdf"},
   {"kind":"html","ref":"/tmp/case_3.html"}
 ]}
```

**Comment 1: the PDF is in the right place, with the wrong path.** Row-level `attachments` is the slot for inputs, and the full report viewer shows them ahead of the first user turn. The `ref` should be relative to the flow root, the folder containing `baseline/` and `v2/`:

```json
"attachments": [{"kind":"pdf","ref":"baseline/inputs/case_3.pdf","alt":"source doc"}]
```

**Comment 2: the HTML is an output.** Write it under the variant directory, here `v2/out/`, rather than `/tmp`. Attach it in the trace file, which records the conversation turn by turn, on the turn that generated it:

```json
{"role":"assistant","content":"...","attachments":[{"kind":"html","ref":"v2/out/case_3.html"}]}
```

**Comment 3: the lite report is no exception.** The author noted that they may only run the lite report. It renders no artifacts and links to trace files only, so reviewers and the transcript-reading analyzer follow each `ref` to the file on disk. Root-relative paths are the rule for both report types.

**Comment 4: expect one preview.** If that assistant turn also contains the page as a fenced HTML block, the full viewer will withhold the block's inline-render toggle, since the turn has `attachments`. The text remains readable as source and the attachment supplies the rendering.